**Lab exercise: two Bedrock streaming services on `anthropic` 1.x (Python)**

*Setup.* Two services stream Claude responses from Amazon Bedrock with the `anthropic` Python SDK, and both are moving from 0.x to 1.x. Each creates its client like this:

```python
client = AsyncAnthropicBedrock()
```

Service A's Dockerfile sets `AWS_REGION`, and its stream loop has a branch that ignores `amazon-bedrock-invocationMetrics` frames. Service B's deployment manifest sets `AWS_DEFAULT_REGION`, and its loop copies the contents of those frames to a dashboard.

*Tasks.* (1) Confirm which SDK version the environment holds. (2) Decide whether the constructor needs editing. (3) Decide what happens to each loop.

*Solution 1.* After installing 1.x, run:

```bash
python -c "import anthropic, httpx2; print(anthropic.__version__)"
```

The command imports both `anthropic` and `httpx2`, then prints the installed SDK version.

*Solution 2.* Neither constructor changes. Leaving out `aws_region=` still works on 1.x when the deployment supplies a region, and here the Dockerfile and the manifest demonstrate that it does. Env files and AWS profile config are the other places that can provide such evidence.

*Solution 3.* On 1.x the SDK skips Bedrock stream event types that it does not know, where 0.x yielded them. The invocation metrics frame is the only known event affected. Service A's branch can therefore never match again and can be deleted. Service B consumed the metrics, so its dashboard loses that input on 1.x. The team should list the loss in the upgrade report as a decision for the service owner, and the SDK asks users in this position to open an issue.